**`claude --version` and the Claude for Government minimum**

`claude --version`, run in a terminal, shows which version of the Claude Code command-line tool a device has. For a connection to Claude for Government, where Claude Code is in early access, the result must be 2.1.336 or later. IT administrators check this as one of the prerequisites before connecting a device.

```bash
claude --version
```